**Container-based sandboxing for the Claude Agent SDK**

Container-based sandboxing means running the Claude Agent SDK inside a sandboxed container. It provides four things: process isolation, resource limits, network control, and an ephemeral filesystem. One question to answer when choosing a provider is who runs the sandbox. A sandbox-as-a-service provider operates the infrastructure for you. Self-hosted options, such as Docker, gVisor, and Firecracker, give you software to run on your own.